Developers looking for the list of Zoom Rooms API endpoints can find Zoom's official version in the API Hub OpenAPI document at https://developers.zoom.us/api-hub/rooms/methods/endpoints.json. Requests to those endpoints use the base URL `https://api.zoom.us/v2`. A mirror of that document, laid out as an endpoint inventory, ships with the partner-built Zoom plugin for Claude in the anthropics/knowledge-work-plugins repository on GitHub. Its path is `partner-built/zoom-plugin/skills/rest-api/references/rooms.md`.